**The sandbox around MCP Apps**

MCP Apps, the interactive HTML interfaces returned by Model Context Protocol (MCP) servers, run in a sandboxed iframe, an embedded and restricted page frame. The host application that displays the conversation controls this iframe. Inside it, an app cannot access the parent page, steal cookies or escape its container. Because of these guarantees, a host can safely render third-party apps without having to trust the server's author completely.